**Three objects behind every Claude Managed Agents run**

Claude Managed Agents divides a run among an environment, an agent and a session. In Python all three are reached through the `anthropic` package (`pip install anthropic`), and each has a create method in the `beta` namespace of the client: `client.beta.environments.create`, `client.beta.agents.create` and `client.beta.sessions.create`.

The environment is defined by a name and a `config`. The example below is of type `cloud` and uses `limited` networking with package managers and MCP servers allowed:

```python
environment = client.beta.environments.create(
    name="my-dev-env",
    config={
        "type": "cloud",
        "networking": {"type": "limited", "allow_package_managers": True, "allow_mcp_servers": True},
    },
)
print(environment.id)  # env_...
```

Its identifier begins with `env_`, and a session refers to it by that value.

The agent is the reusable definition that a session runs. Order matters here, because a session cannot be started without an agent that already exists. A program therefore needs the result of `agents.create()` before its first session.

The session ties the other two together. With `agent` holding the object that `agents.create()` returned, the call looks like this:

```python
session = client.beta.sessions.create(
    agent={"type": "agent", "id": agent.id, "version": agent.version},
    environment_id=environment.id,
    async_tools={"type": "enabled"},
)
print(session.id, session.status)
```

The environment is passed as a plain ID in `environment_id`. The agent is passed here as a dictionary with `type`, `id` and `version`, and the same parameter also accepts the ID alone, written `agent=agent.id`. The call returns a session object, from which the program can read `id` and `status`.